**Reporting bad HTTP statuses and network failures to Claude in Python**

A tool that calls an API can receive a status other than 200, fail at the network level, or get back invalid JSON. To give Claude a description of each case in place of a bare exception string, a Python Claude Agent SDK `@tool` handler checks `response.status_code != 200` after its `httpx` request and wraps the body in `try/except Exception as e`. Both returns carry the `"is_error": True` flag.

```python
# inside the try block, after the httpx request
if response.status_code != 200:
    return {
        "content": [{"type": "text", "text": f"API error: {response.status_code} {response.reason_phrase}"}],
        "is_error": True,
    }
```

```python
# inside the except Exception as e block
return {
    "content": [{"type": "text", "text": f"Failed to fetch data: {str(e)}"}],
    "is_error": True,
}
```